**"Always ask" connector tools under Skip mode**

"Always ask" is a setting you can give a connector tool, and it is the exception to the "Skip all approvals" permission mode in Claude in Chrome (available on paid plans). Skip normally means that Claude doesn't pause to ask and nothing checks its actions automatically. For a tool marked "Always ask," Claude is built to ask before each use, even in Skip. One caveat applies: a scheduled task may finish without it.